**My token endpoint rejects anything without a client secret. What secret does Claude send when it identifies itself to my MCP connector with CIMD?**

With `token_endpoint_auth_method: "none"`, it sends no secret. CIMD (Client ID Metadata Document) means that Claude's `client_id` is an HTTPS URL pointing to its registration details. In the `"none"` case Claude authenticates as a public client, so your token endpoint must accept requests that rely on PKCE (RFC 7636) alone, without a client secret. This is why Claude normally looks for `"none"` in `token_endpoint_auth_methods_supported` before it selects CIMD.

A confidential option also exists. If your authorization server metadata lists `private_key_jwt`, Claude can present a second, confidential metadata document instead.